Enterprise Frontier Safeguards is one of the data controls on the Claude Platform. It is open to eligible customers and gives them two things together: the privacy of zero data retention, abbreviated ZDR, and safeguards for detecting misuse. Anthropic describes those misuse-detection safeguards as "state-of-the-art".